User profiles on the Claude API don't require an organization to share identifying information about its end customers, the customers who use Claude through its product or platform. This applies both to creating a profile and to using one. Anthropic can still tell each end customer's API traffic apart from the organization's own usage and from the traffic of other end customers.